**Declaring that an MCP server sends logs**

Sending log message notifications puts an obligation on a Model Context Protocol (MCP) server: it has to declare this among its capabilities, and the requirement is a MUST. The declaration is an empty object under the key `logging`, written like this:

```json
{"capabilities": {"logging": {}}}
```

Developers of new servers should note that protocol version `2026-07-28` deprecated Logging, so this declaration mainly concerns existing implementations that still emit such notifications.